An instructional coach reviews two math lesson plans made with the same skill. One ends with a disclaimer at the bottom and the other does not, and she wants to know why they differ.

The explanation is how Anthropic's `k12-lesson-plan-creation` skill grounds a lesson in standards. Its math reference points to "Step 2 — Ground in standards" in SKILL.md and gives two paths, depending on whether the Learning Commons Knowledge Graph is connected. That connector gives Claude access to academic standards across all 50 states and the progressions beneath them.

If it is connected, Claude is to use the Mathematics part of `references/learning-commons-kg.md`. If it is not connected, Claude is to proceed from best knowledge and add a disclaimer footer. Under these instructions, the plan with the footer is the one built without the connector.